**I've got agents talking to each other in Claude Code. Does anything check what Claude tells another agent before the message lands?**

Yes, in Claude Code v2.1.222 or later. In auto mode, outside Code Mode, the classifier model that reviews actions for you also reviews messages Claude sends to another agent with the `SendMessage` tool, before Claude Code delivers them. The same review runs in plan mode while the classifier is reviewing commands there.

Two things can let a message skip the review: an allow rule that matches `SendMessage`, or a `PreToolUse` hook that returns `"allow"`. If you want these messages reviewed, check your rules and hooks for either one.